**Code review: shared Claude Code setup for a team pinned to 2.1.195**

The pull request adds one environment line and one settings file.

```bash
export CLAUDE_CODE_MAX_RETRIES=50
```

```json
{
  "respondToBashCommands": false,
  "teammateMode": "iterm2"
}
```

**Comment 1, `CLAUDE_CODE_MAX_RETRIES=50`: change requested.** The description says this is for overnight unattended runs. On 2.1.195 the value 50 exceeds the limit, because Claude Code 2.1.186 (June 22, 2026) capped the variable at 15 and named `CLAUDE_CODE_RETRY_WATCHDOG` as the option for unattended sessions. The watchdog began lifting that cap of 15 only in 2.1.199 (July 2, 2026), so a value above 15 needs both the watchdog and an upgrade.

**Comment 2, `respondToBashCommands`: confirm the intent.** Since 2.1.186, a command run with the `!` bash prefix triggers Claude to respond to its output. Setting the key to `false` restores the earlier behavior, where the output only becomes context. Approved if that is what the team wants. Our pinned version also has live file path autocomplete in `!` mode, which 2.1.193 (June 25, 2026) added.

**Comment 3, `teammateMode`: add a setup note.** The `"iterm2"` value was added in 2.1.186, along with a warning when auto mode cannot find the `it2` CLI. Mention that warning in the onboarding text.

**Comment 4, optional addition.** Two teammates reported stray clicks in fullscreen mode, where select menus (permission prompts, `/model`, `/config` and others) became clickable in 2.1.187 (June 23, 2026). Version 2.1.195 (June 26, 2026) added `CLAUDE_CODE_DISABLE_MOUSE_CLICKS`, which disables click, drag and hover but keeps wheel scroll.